**A self-hosted mail server that keeps prompting**

An engineering consultancy hosts its own Microsoft 365 MCP server under the entry name `corp-mail`. Staff approve every email search, and Oksana, the systems administrator, wants those prompts gone.

In Claude Desktop on 3P, version 20.12914.0 or later, a remote Microsoft 365 server that an organization hosts, at any address, gets prompt-free read-only tools in the Claude tab. Its `managedMcpServers` entry needs `transport` set to `http` and a `name` of `Microsoft 365`, `microsoft-365`, `microsoft_365`, or `m365`, in any letter case:

```json
"name": "m365",
"transport": "http"
```

This applies to up to 23 of the read-only tools in Anthropic's Microsoft 365 server that have no `toolPolicy` entry, such as `outlook_email_search`, `sharepoint_search`, `chat_message_search`, and `read_resource`. Oksana checks the server's account first: if it uses one account for everyone, Claude can read whatever that account can read.